**Q: Wrote the function and handed it to my self-hosted worker. Is that all, or does the agent itself need to be told something too?**

The agent needs to be told too. Serving a custom tool (a tool your own code runs) from a Claude Managed Agents self-hosted sandbox, a beta feature, has two parts:

1. Declare the tool on the agent by adding an entry with `"type": "custom"` to the agent's `tools`.
2. Register the implementation with the worker.

You have done only the second part. The `name` in the declaration must match the tool that the worker registers, so a worker tool called `get_order_status` needs a declaration with `"name": "get_order_status"`. Watch for typos here, because the worker answers only the tools registered with it.